A veterinary hospital network is adding a "retire this channel" button to its staff portal, and the developer wants the confirmation text to promise that nothing happens while Claude is still answering there. Is that promise safe to print?

Only with a qualification. The button would call the channel removal request of the Claude Tag API, a beta for Claude Enterprise organizations only. For most organizations that request needs Claude off, and it removes nothing while Claude is on.

The exception is an organization with a restricted compliance configuration, such as zero data retention. Such an organization can't turn Claude off through the API, so its request removes the channel even while Claude is on. The developer should find out which case applies to the network before choosing the wording, because under a restricted configuration the portal's own confirmation has to guard against removing an active channel.